The installer for a public library's catalog connection to Claude rejects the credential it was given, and the developer can't mint another one personally.

What's needed is a new setup token for the Claude Enterprise MCP tunnel. When the setup token is missing, or setup failed with it, the developer asks an Owner (Owner or Primary Owner) to create one for this same tunnel. The Owner opens the tunnel's page from **Organization settings > Tunnels** in claude.ai and uses **Setup tokens**. The developer then runs setup with the new token. Should it fail the same way, the next step is to contact their Anthropic account team.

One check comes first: setup doesn't run at all if the install's certificate option is your own server certificate, the option that `kubectl apply` requires. Research preview tunnels need release 3.0.0 or later for these steps.